While setting up a recipe-planning agent, a developer wrote a small wrapper whose only purpose was to attach a beta identifier whenever his code created the container template for the agent. He assumed the call would need it every time.

For Claude Managed Agents, that wrapper is unnecessary on this call. The container template is called an environment, and when it is created through the SDK with `client.beta.environments.create`, the SDK adds the `managed-agents-2026-04-01` beta automatically. His TypeScript can pass only the name and the configuration:

```ts
const env = await client.beta.environments.create({
  name: "my_env",
  config: {
    type: "cloud",
    networking: { type: "limited", allow_package_managers: true, allow_mcp_servers: true },
  },
});
```

Nothing in this code mentions `managed-agents-2026-04-01`, yet the request carries it. He can delete the wrapper and call the SDK method directly to create the environment that his recipe sessions will use.